**Q: One of our users says that our managed MCP server never connects, and `/mcp` in Claude Code shows it as held by a mod. I thought user mods couldn't touch managed servers?**

On Claude Code v2.1.323 or later, a user's mod (a plugin that runs code inside Claude Code) can keep a managed MCP server from connecting. In that user's session, `/mcp` lists the server as held by the mod, which matches the report. The built-in guard's protection of a managed server's tool list and tool descriptions applies to a server that has connected. To prevent the hold, stop user-installed mods from loading by setting the guard's `allowManagedModsOnly` option to `true` in managed settings.